An archived agent or archived environment in Claude Managed Agents is closed to new sessions. An agent is the persisted configuration that a session references, and an environment determines where the session's tools execute. After either is archived it is read-only, and a session created later cannot reference it. Sessions that already exist are not stopped and continue running. Since there is no unarchive, the resource never becomes available to new sessions again.